After redesigning the settings screen of her booking plugin, solo developer Ines notices that her WordPress directory screenshots show the old interface. The icon and banner are dated too, and she wants the pictures to agree with the captions in her readme.

WP Repo Standard, a plugin in the Claude marketplace, includes a component called assets for this work. It makes or refreshes a WordPress plugin's directory images, which are kept in the `.wordpress-org/` folder. Three kinds of image are covered: the icon, the banner and the screenshots that match the captions in `readme.txt`.

The listing says assets produces the images from a local site and headless Chrome, meaning Chrome run without a visible window. Since assets can refresh images as well as make them, it suits Ines's published plugin and would also suit one that has no directory images yet.